The `zoom-general` use-case index, in the partner-built Zoom plugin of anthropics/knowledge-work-plugins, includes guides for operating and shipping integrations. "QSS Monitoring" monitors Zoom quality statistics and performance indicators. "Minutes Calculation" computes usage and minute metrics, and "Usage Reporting and Analytics" collects and analyzes usage/reporting data. "HD Video Resolution" enables and troubleshoots high-definition video requirements. "SDK Size Optimization" reduces bundle/runtime footprint, and "SDK Wrappers and GUI" evaluates wrapper patterns and GUI frameworks. "Testing and Development" covers local testing patterns, mocks, and safe development loops. "Marketplace Publishing" ships an app through Marketplace review, and "Enterprise App Deployment" deploys, governs, and operates integrations at enterprise scale.